The uptime dashboard for an escape-room puzzle generator is solid green, yet a customer reports asking for a puzzle and never getting one. The logs show a successful status for that call to Claude Fable 5.2.

A successful status doesn't rule out a refusal. Claude Fable 5.2 runs safety classifiers, and a request they decline comes back from the API as HTTP 200, so error handling keyed to status codes never runs.

The signal is in the response body. The developer checks two fields on every reply:

1. `stop_reason`. The value `"refusal"` means the request was declined.
2. `stop_details`. This object names the policy area that fired.

With that check in place, the generator can log the policy area, count refusals on the dashboard, and tell the customer that the request was declined.